Shopify Customer Support by Chatway, a plugin in the Claude marketplace, includes one connector and six skills. The connector is named Chatway and connects to `mcp.chatway.app`. The skills are `chatway-ai-reply-assistant`, `chatway-connect-channels`, `chatway-customer-context`, `chatway-real-time-events`, `chatway-shopify-orders` and `chatway-shopify-pre-purchase`. Together these make up the "What's included" part of the plugin's listing.